**Comparison: Claude Platform on AWS and Claude Enterprise in AWS Marketplace**

Two of the ways to run Claude on Amazon Web Services (AWS) send billing through AWS while delivering different things. Anthropic describes both in its on-demand webinar "Enterprise Transformation with Claude on AWS: Paths to Production".

| | Claude Platform on AWS | Claude Enterprise in AWS Marketplace |
|---|---|---|
| What the company gets | Access to the full Anthropic API | The full Claude Enterprise product |
| What the company does with it | Builds on it | Rolls it out |
| Role of AWS | Handles billing and sign-in | Bills seats and usage |
| Emphasis | Frontier developer features from day one | SSO, admin controls, native integrations |

Claude Platform on AWS is an API offering, meaning that engineers write software against it. Anthropic says it is built for teams that want frontier developer features from day one, and those teams reach the whole Anthropic API while sign-in and billing stay with AWS.

Claude Enterprise in AWS Marketplace is the complete Claude Enterprise product. It comes with SSO (single sign-on), admin controls and native integrations, and AWS bills for both the seats and the usage.

Neither option is presented as the one right answer. The webinar holds that no single path exists for running Claude on AWS, and that the decision turns on the needs of the compliance team, the tools engineers already have in use, and the number of people across the company who need access.